The SDK Working Group owns per-SDK governance in the Model Context Protocol (MCP) project. This topic is out of scope for the Governance Working Group, which deals with governance for the project as a whole. The two groups are related, and they coordinate on where the boundary falls between project-wide governance and the governance of an individual SDK.